# Three kinds of result in the Binder Gauntlet developability checks

Binder Gauntlet is a skill in the GitHub repository anthropics/life-sciences that has Claude design and assess de novo miniprotein binders. Its developability checks yield results that are read in different ways, as three of them show.

| Check | What is reported | What it is read against |
|---|---|---|
| Gene synthesis | GC %, longest homopolymer, direct or inverted repeats in a codon-optimised coding sequence | Stated values: GC aim 40–60 %, homopolymer flag ≥ 8, repeats ≥ 12 bp |
| Half-life | A class implied by the format | Bare binder < 30–50 kDa: renal filtration, minutes–hours; albumin-binding: days; Fc: days–weeks |
| HLA class II scan | Predicted strong-binder density per 100 residues | The same density for reference proteins run identically |

The gene synthesis items are measured on the DNA sequence. They are included because vendors' complexity screens turn down sequences on GC content, long single-base runs and repeats.

Half-life is a category attached to a format. The classes run from minutes or hours for a small bare binder cleared by renal filtration, through days for albumin binding, up to days or weeks for an Fc format.

The epitope figure is comparative and exists only when a suitable predictor is installed. It appears beside reference proteins processed the same way. Whatever the number, Claude is told never to label a de novo sequence "human-like". The skill's reference identifies epitope density and aggregation risk as the two immunogenicity levers open to computation, and it names in vitro work, specifically MAPPs and donor T-cell assays, as decisive.